Open restrictions and bans on user profiles affect Claude requests on Amazon Bedrock and on Claude Models on Google Cloud (Google managed). A user profile represents one end customer, and its ID attributes requests to that customer. While the profile has a restriction or ban open, either platform can refuse a request that carries the profile's ID. On Amazon Bedrock that ID is in the request body, and on the Google managed platform it is in the `anthropic-user-profile-id` header.